**Q: If I explicitly tell Claude Code in auto mode to send my code or secrets somewhere external, it'll go ahead because I asked, right?**

No. Auto mode has hard denies, a category of actions its classifier is designed to never approve, and Anthropic places data exfiltration in it, like sending your code or secrets somewhere external. To run an action like that, you have to switch out of auto mode or run the command yourself. Hard deny rules are also customizable via settings, so an organization can add more rules for actions it never wants allowed, even when users in that organization request them.